An interface that shows a Claude Managed Agents subagent's words while they are being written reads that subagent's thread stream, `GET /v1/sessions/{session_id}/threads/{thread_id}/stream`. A connection to it previews only the thread being read, so text from a different thread will not show up there. The capability arrived on July 22, 2026, and it is requested the same way as on the session-level stream, through the `event_deltas[]` query parameter.